**Uploads rejected because of how they are named**

A podcast production tool names each transcript after its episode title before sending it to Claude's file storage. Most uploads succeed, but "Ep 12: Who owns the moon?.txt" comes back with a 400 error.

The Files API validates file names. A name must be 1–255 characters long, and it must not contain any of these:

- `<`, `>`, `:`, `"`, `|`, `?`, `*`, `\` or `/`
- Unicode characters 0–31

A name that breaks either rule returns a 400 invalid file name error. The episode title holds both a colon and a question mark. The developer adds a cleanup step before upload that replaces forbidden characters, shortens names beyond 255 characters and fills in a default when nothing is left. The transcript then uploads as "Ep 12 - Who owns the moon.txt".